Meeting notes at an architecture firm are cleaned up by a service pinned to claude-sonnet-4-6. Its maintainer wants each model call to show up in the firm's monitoring tool and assumes this means first moving to a newer model and retesting every prompt.

No model change is needed. OpenTelemetry tracing in the Anthropic SDK supports claude-sonnet-4-6 along with five other Claude 4.x models: claude-opus-4-8, claude-opus-4-7, claude-opus-4-6, claude-opus-4-5-20251101 and claude-haiku-4-5-20251001.

What should be current is the SDK. The maintainer installs or upgrades to the latest Anthropic SDK, adds the OpenTelemetry SDK if the service doesn't use it yet, and registers a tracer provider, the object that creates spans and passes them to an exporter. A span is the record of one operation, and the Anthropic SDK can emit one for each request. The existing calls to claude-sonnet-4-6 remain as written.